A working life scientist with no background in AI may wonder which Claude Academy course fits. Whether the person does bench research, computational research or clinical work, the course aimed at them is AI Fluency for Scientists, which is in beta. Prior AI experience is not a requirement for taking it.